**Q: I'm new to this and a bit lost. Bluenote has "document processing" agents and "technical documentation" agents, and those sound like the same thing to me. What's the difference?**

One type reads documents and the other writes them. Both are Claude-powered agents that Bluenote built for life sciences work, as described in Anthropic's case study. Document processing agents extract key information from scientific documents in minutes instead of hours. They scan hundreds of pages to identify critical data points, research findings and regulatory requirements. Technical documentation agents create regulatory documents with proper citations. Their output includes study reports, validation documentation and compliance forms needed throughout the drug and device development process.